Claude Sonnet 5.6's prefix check, which by default rejects a Messages API request when content before a returned `thinking` block has changed, is not applied the same way on older models. Claude Sonnet 5, Sonnet 4.6, Sonnet 4.5, Sonnet 4 and Haiku 4.5 don't run it at all. Claude Sonnet 5.5 and Haiku 5.5 might accept a request that Sonnet 5.6 turns down. Code that edits history can therefore work on any of these models and fail after migration, so conversations should become append-only before the switch.